Updating the outbound calling countries or regions of a Zoom Phone user, site, common area or account is a PATCH request, and reading the current ones is a GET request. The level is chosen by the path prefix, while the ending stays the same in all four cases. That shared ending in the Zoom Phone API is `outbound_calling/countries_regions`, shown here for a user and for a common area:

```
PATCH /phone/users/{userId}/outbound_calling/countries_regions
GET   /phone/common_areas/{commonAreaId}/outbound_calling/countries_regions
```